**The built-in guard and mod approvals**

Claude Code's built-in guard, `sec-default@builtin`, limits what happens when a user's mod (a plugin that runs code inside Claude Code) approves a tool call from Claude. With the guard loaded, three outcomes hold by default. A call refused by a `deny` rule stays refused, a call that an `ask` rule would prompt for still prompts, and a call blocked by a `PreToolUse` hook stays blocked. It doesn't matter which settings file has the rule or hook.